`SECURITY.md`, in the `modelcontextprotocol/modelcontextprotocol` GitHub repository, is what a reporter reads before filing a Model Context Protocol (MCP) vulnerability report. It says what to include in the report, describes the MCP trust model, and lists what remains in scope. It also names behaviors that are intentional rather than vulnerabilities: stdio command execution, denial of service by a stdio peer, server side effects, and LLM-driven tool invocation.